**`.ps1` status line scripts and slow starts on Windows**

A `.ps1` status line script on Windows can be slow to start for a few minutes after a user first opens Claude Desktop on third-party (3P). During that period it can hit the 10-second limit, which hides the status line above the message box and logs `was stopped after 10 seconds` in `main.log`. A `.cmd` or `.exe` file starts faster. Nothing needs fixing if the line appears after a later turn ends or the app regains focus.